The road trip planner quickstart, found at `managed-agents/roadtrip-planner` in Anthropic's `anthropics/claude-quickstarts` GitHub repository, is a Next.js chat built directly on a Claude Managed Agents session. Its agent plans road trips around any US national park. One screen shows four API features: live turn streaming with `event_deltas`, vault credential injection with `injection_location`, per-session overrides with `agent_with_overrides`, and agent-to-agent plan review with a `multiagent` coordinator.